# Worked example: sizing the Claude apps gateway's Postgres connection pool

A team runs the Claude apps gateway with autoscaling and wants to know whether its PostgreSQL database has enough connections. Each gateway replica opens up to `store.max_connections` connections, five by default. The rule to satisfy is:

```
replicas × store.max_connections ≤ connections left for the gateway
```

**Step 1: count replicas at their peak.** Begin with the autoscaling maximum, or the replica count if you don't autoscale. Add the extra replicas that a rolling update starts before it stops old ones. This team's maximum is six, and its rolling updates start at most two extras, giving eight. On Amazon ECS with default settings, and on Cloud Run, the extras can be as many again as the starting figure.

**Step 2: multiply by the pool.** With the default pool, demand is (6 + 2) × 5 = 40 connections.

**Step 3: find what the database has left.** Take the database's `max_connections`, then subtract what it reserves and what other clients hold. PostgreSQL reserves `superuser_reserved_connections`, three by default, and a managed service can reserve more, so check its documentation. Here `max_connections` is 50 and other clients hold two: 50 − 3 − 2 = 45.

**Step 4: compare.** Forty is below 45, so the deployment fits.

Had the total been too large, the team could have changed one of three things:

- Raise the database's `max_connections`.
- Run fewer replicas, or have the orchestrator start fewer extras during a rolling update.
- Lower `store.max_connections`.

The third option carries a risk when spend limits are on. A pool too small for a replica's load can leave spend checks timing out while they wait for a connection, and the gateway then logs `spend check failed: spend precheck timed out`.